# Practice problems: prices and capacity on Claude Fable 5.2

**Problem 1.** A job sends 3 million uncached input tokens and receives 500,000 output tokens. What does it cost on Claude Fable 5 and on Claude Fable 5.2?

*Solution.* Claude Fable 5 charges $10 USD per million input tokens and $50 USD per million output tokens: $30 + $25 = $55. Claude Fable 5.2 charges $8 USD and $40 USD: $24 + $20 = $44. The same two pairs of prices hold for Claude Mythos 5 and Claude Mythos 5.2.

**Problem 2.** An agent reads 25 million tokens from the prompt cache. Compare the models.

*Solution.* Cache read prices depend on the model. At $1 USD per million tokens, Claude Fable 5 or Claude Mythos 5 bills $25. At $0.20 USD per million, Claude Fable 5.2 or Claude Mythos 5.2 bills $5.

**Problem 3.** A team has headroom under its Claude Fable 5 rate limit and holds a Priority Tier commitment. Can it move all production traffic to `claude-fable-5-2` on that basis?

*Solution.* No. Claude Fable 5 shares a rate limit with Claude Fable 5.1, while Claude Fable 5.2 has a separate one that must be checked first. Priority Tier covers Claude Fable 5 and does not support Claude Fable 5.2, so that capacity is planned separately.

**Problem 4.** Are the totals in Problems 1 and 2 a forecast of the new bill?

*Solution.* They assume identical token counts on both models. After switching to Claude Fable 5.2, measure cost and latency again and repeat the effort sweep (a comparison of effort levels) on your own evals. Also review carried-over system prompts, skills, and other instructions, which were designed for earlier models.